`output_format` is a deprecated Messages API parameter for structured outputs. Code moving from Claude Sonnet 4.5 or Claude Haiku 4.5 to Claude Sonnet 5.6 gets a 400 error when it sends `output_format` without the `structured-outputs-2025-11-13` beta header. The fix is to move the parameter's value to `output_config.format`. SDK spellings vary: Ruby uses `output_config.format_`, Java and PHP use `outputConfig.format`, and C# and Go use `OutputConfig.Format`.